Kwame oversees software spending for a research institute and wants a warning before a group's shared Claude allowance is gone, so that he is not surprised when people are stopped near the end of the month.

Claude pooled budgets, which give a group one shared monthly amount, come with email alerts. Admins with billing permissions get an email at 50%, 75%, 95%, and 100% of a budget. These four thresholds mark the halfway point, three quarters, nearly full, and fully used. The alerts go to admins who hold billing permissions, so Kwame needs those permissions to receive them. The early alerts matter because a member stops once every pooled budget they can use is used up.